A file of at most `100 MB` and a duration of at most `2 hours` are the ceilings on media sent for synchronous transcription through the fast-mode API of Zoom Scribe. Both numbers are described as the current limits by "Common Drift and Breaks", the Scribe troubleshooting guide included in the partner-built Zoom plugin of the anthropics/knowledge-work-plugins repository.